Code still holding a customer's old OAuth access token has only a few minutes left once you refresh, because the earlier token then stops working. A refresh in Claude Platform Linked billing (beta) returns two replacements: a new `access_token`, and a new `refresh_token` that supersedes the one in your request. To compute when each expires, read the lifetimes, given in seconds, from `expires_in` for the access token and `refresh_token_expires_in` for the refresh token.